Skip or fail: those are the two outcomes when a Claude API SDK is told to use a login profile that was never created. Skipping happens in TypeScript SDK versions before 1.0 and in PHP SDK versions before 1.0. Current Anthropic SDKs fail with an error and do not fall through. The setting involved is the environment variable `ANTHROPIC_PROFILE`, which holds the profile's name.